Having HIPAA readiness enabled for an organization is one reason the Claude API can refuse an async tools request on a model that supports the feature. A call that can't be async is another. Async tools are the mechanism for replying to a slow tool call immediately and supplying the result afterward. Rejections like these can occur even while the Models API shows `true` for the model's `async_tools.supported` capability.